**Review comments on a draft Claude Platform workspace plan**

The draft divides one Claude Platform organization into workspaces, which separate API usage while billing and administration remain centralized.

> Draft: "Workspaces: ws1, ws2, ws3, all with identical settings."

Names should state purpose, as "Production - Customer Chatbot" and "Dev - Internal Tools" do. If these three are environments, their settings should also differ. Development suits testing and experimentation with lower rate limits. Staging handles pre-production testing with production-like limits. Production takes live traffic with full rate limits and monitoring.

> Draft: "All departments share ws3."

Consider a workspace for each team, which gives cost allocation and access control. A typical split gives engineering developer access, gives data science its own API keys, and gives support limited access for customer tools.

> Draft: "The same plan will apply on Claude Platform on AWS."

Verify that first. Workspace roles and API keys, which the team split relies on, work differently on Claude Platform on AWS and on Claude Models on Google Cloud (Anthropic managed). Access on those platforms should be checked before the plan is finalized.

> Draft: "Keep the count low, because we may run out."

The default ceiling is 1,000 workspaces for each organization, and neither archived workspaces nor the default workspace counts toward it. The account team handles requests for more.

> Draft: "Limits and reviews: later."

Put them in now. Billing, access control and usage tracking needs belong in the plan before any workspace is created. Add spend and rate limits to prevent unexpected costs and distribute resources fairly, schedule periodic membership reviews, and monitor consumption by workspace with the Usage and Cost Analytics API.